**Getting a person's name on Claude's channel joins in the Slack audit log**

An admin running Claude Tag may want Slack's audit log to name a person whenever Claude enters a channel. Joins triggered by the **Add to channel** or **Approve and post** buttons don't provide that, because the member's selection is invisible to Slack's log and the entry is credited to the Claude app. Invites do provide it, since Slack logs them under the inviting member. The method to recommend to members is therefore the Slack invite command:

```
/invite @Claude
```